Claude Security, Anthropic's product for scanning codebases for vulnerabilities and drafting targeted patches, is open in public beta to all Claude Enterprise customers as of April 30, 2026. Enabling it is a task for admins, who turn it on in the admin console. Before this beta, access was through a limited research preview named Claude Code Security.